# Troubleshooting: common mix-ups with the Compliance API activity feed

These entries concern `GET /v1/compliance/activities` in the Claude Compliance API.

**"Where does the key go in the request?"**
The compliance API key is sent as a bearer token in the `Authorization` header. With curl, the header is written as follows:

```bash
-H "Authorization: Bearer $ANTHROPIC_COMPLIANCE_API_KEY"
```

Check that the environment variable is spelled `ANTHROPIC_COMPLIANCE_API_KEY`, that it is set in the current shell, and that the word `Bearer` precedes it.

**"My code cannot find `ip_address` on an activity."**
In the sample `abuse_decision_received` activity, that field is nested inside the `actor` object rather than placed on the activity. An API actor has `"type": "api_actor"` and carries `api_key_id`, `ip_address` and `user_agent`. Other actor kinds exist, such as `UserActor`, so test `actor.type` before reading those three fields.

**"A workspace spend limit looks 100 times too large."**
On a `workspace_spend_limit_updated` activity, which reports a changed amount for a workspace-level API spend limit, `limit_usd` and `previous_limit_usd` are given in USD cents. The names suggest dollars, but 100000 stands for $1,000. Divide by 100 before display.

**"The old and new amounts seem reversed."**
`limit_usd` is the value after the change, and `previous_limit_usd` is the value before it. Either may be null or omitted.

**"Some activities I expected are absent."**
Certain activities, including some sign-in and sign-out events, apply to several organizations and are copied to each. A key restricted to one organization returns that organization's copies. A key for the parent organization never returns copies, even when filtering by `organization_ids[]`.